Last month Mei, a contracts manager, got a useful summary of an old vendor review from Claude. This week she needs it again and can't remember where it ended up.

When using the Legal plugin's `/brief` skill in Claude Cowork, the fix is part of setup. In the chat bar, Mei picks a place that Claude can read, edit, and save to. There are two kinds to choose from: a working folder, in the Claude desktop app, or a project. Once she has chosen one, every brief (the short, cited write-up that `/brief` produces) lands somewhere she can find it later. Mei does this alongside adding the plugin and connecting her tools, before she tells Claude to tailor the skill to her team.